**Keeping inference in the United States with Claude Desktop on Claude Platform on AWS**

To hold inference inside the United States when Claude Desktop on 3P uses Claude Platform on AWS, the Anthropic-operated Claude API billed through AWS, make two changes to the workspace: choose `us` as the default and permit no value other than `us`. This works for Claude 4.6 and later models. Picking a US AWS region is not a substitute, because the region only sets which address Claude Desktop calls. The setting that controls location is the workspace's default inference geography.